**A colleague mentioned "compaction" on the Claude API. What is it, when does it kick in, and can any model do it?**

Compaction is a beta feature for long conversations. Once a request's input tokens reach the compaction trigger, which defaults to 150K, the API automatically summarizes the earlier context. The summarizing happens server-side, so you don't write it yourself.

It is limited to certain models: Fable 5, 5.1 and 5.2, Mythos 5, 5.1 and 5.2, Opus 4.6 and later, and Sonnet 4.6 and later.

You enable it on the request, and your code then has one duty. The API returns a `compaction` block, and that block must be passed back on subsequent requests, so store each response's full content rather than only its text.